**Counting a model's thinking without double counting (TypeScript Agent SDK)**

A model's output total in the per-model `ModelUsage` statistics of the Claude Agent SDK for TypeScript is `outputTokens`, and that total includes thinking tokens. A separate optional field shows how many thinking tokens the model generated, and it should never be added on top. Expect the field to be missing until some turn has run on a Claude Code version that records it, and expect an incomplete number from a resumed session that began on an older version. The field is `thinkingTokens`, available from Agent SDK v0.3.257.

```typescript
function report(usage: ModelUsage) {
  console.log("total output:", usage.outputTokens);
  console.log("of which thinking:", usage.thinkingTokens);
}
```